Claude Code, as Anthropic's "Claude Code: Foundations" webinar describes it, is "the agentic coding tool that lives in your terminal and your repo." In other words, it is a coding agent that works in the developer's command-line terminal and inside the code repository itself. The webinar uses this description to introduce the tool to people who have not used it before.